Token-threshold compaction is one of two ways to use the compaction beta in the Claude API, in which the model summarizes a long conversation; the other way is on demand. With Claude Opus 5.6 in threshold mode, each request that turns compaction on has to carry a `max_tokens` of at least 16,000. At `xhigh` or `max` effort the floor is 64,000, with a streamed response. If any such request uses a lower limit, the summary can come back truncated or be absent, and the API reports no error.

```json
{ "max_tokens": 16000 }
```